**Why the cursor stops inside a file path in Claude Code**

Moving backward by word through `src/utils/foo.ts` in Claude Code v2.1.261 or later, the cursor halts four times: before `ts`, then `foo`, then `utils`, then `src`. The reason is that only consecutive letters and digits form a word, while marks like `/`, `.` and `_` act as separators. Chinese, Japanese and other text without spaces is still handled one word per press. The backward key in this example is `Alt+B`, and the same boundary rule governs `Alt+F`, `Alt+D`, `Option+Delete` and `Ctrl+Backspace`.